**Could someone give me a cheat sheet of which HTTP status goes with which `error_code` in the Claude Enterprise Plugins API?**

The code appears in `error.details.error_code` when one status has several causes that you would handle differently. The pairings are:

| Status | `error_code` values |
| --- | --- |
| 400 | `scan_failed`, `cmek_key_disabled`, `cmek_key_network_blocked`, `unsupported_charset` |
| 403 | `sandbox_egress_restricted` |
| 409 | `plugin_name_taken`, `skill_name_taken`, `scan_pending` |
| 503 | `registration_pending` |

Don't treat this list as closed, since new codes might be added. When your client meets a code that it doesn't know, handle the response the way you handle its HTTP status.